Claude's cost controls depend on how Claude is being run, according to Anthropic's August 2026 guide to cost visibility and control. When Claude runs as a product for an organization's employees, the controls sit with the admin. When it runs as an API behind the organization's applications, they sit with the engineers who build on it. Anthropic says that most large customers use both.